The error handler in a dental-supply catalog writer catches `TypeError` around client creation and prints "conflicting login settings". With the Python `anthropic` package moved from v1 to v2, the friendly message never appears and the script dies on this line:

```python
client = Anthropic(api_key=key, auth_token=token)
```

In v1 that call succeeded. The client sent two headers to the Claude API, `X-Api-Key: <key>` and `Authorization: Bearer <token>`. The `TypeError` that v1 raised applied only to passing two of `credentials`, `config`, and `profile`.

Version 2, the first to use API version `2026-10-21`, allows one credential per client and raises `ValueError` for two or more, including the key-and-token pair. Two edits are needed. The call should pass either `api_key` or `auth_token`, not both, and the handler should catch `ValueError` if it is meant to report conflicting credentials.